A refusal at workspace save, for an Enterprise Frontier Safeguards (beta) Amazon S3 bucket that passed **Test setup**, can have one of two reasons. Something may have changed after the test: a bucket setting, the bucket's KMS key, an IAM role, or an AWS organization policy. Or another Anthropic organization has used part of the setup, or, when the roles have fixed names, the same AWS account. Fix the cause and save the workspace again, except when the sole failed check starts with "Another organization's External Storage", which has its own remedy. Contact your Anthropic account team if the cause is unclear.